A developer building a legal-research assistant trims long chats by summarizing old messages and resending the last few exchanges untouched. Her app also returns Claude's thinking blocks with each request, and she wonders whether the reasoning in those recent exchanges still counts after the trim.

On Claude Platform this pattern is keep-tail compaction, a beta of the Messages API that uses the header `compact-2026-09-04`. She sends only the older turns with `"compaction": { "type": "summarize" }`, then places the returned block in front of the turns she kept. The kept turns go back exactly as stored, thinking blocks included.

One caution applies when thinking blocks are sent back on a model with preserved thinking: the thinking in the kept turns stays valid only while the conditions for kept thinking hold. One of those conditions restricts where she may divide older turns from kept ones.